**Writing a type definition for one Purview label entry. What's nullable?**

Everything except `label_id`. Each entry in the `purview_sensitivity_labels.labels` array from Claude's Compliance API has `label_id`, the GUID of the Microsoft Purview sensitivity label. An entry looks like this:

```json
{
  "label_id": "1e5447a7-0548-4856-b1af-4c253c3ad016",
  "entra_tenant_id": "f44a5b26-9898-45b5-9cf1-e62a1a758d3c",
  "set_at": "2026-09-30T14:02:11Z",
  "has_protection": false
}
```

The remaining fields, including `entra_tenant_id`, `set_at`, and `has_protection`, can be `null` or missing entirely, so declare them both optional and nullable. An entry can also include `label_name`, which follows the same rule. The Get file metadata reference describes each field. These labels are in beta for Claude Enterprise organizations.